**Our export job names everything like `tmp1.csv`, and I'd rather not pick a sandbox location for each file. Does the filename matter to a Claude Managed Agents agent?**

It does, so rename the exports before uploading. In Claude Managed Agents (beta), `mount_path`, the field of a file resource that sets the file's location in the sandbox, is optional, and you can leave it out. The uploaded file should still have a descriptive name so that the agent can identify what it is. Something like `march_orders.csv` says far more than `tmp1.csv`.

A Python resource entry without a path looks like this:

```python
{"type": "file", "file_id": "file_abc123"}
```

With `mount_path` omitted, the file is placed at `/mnt/session/uploads/<file_id>`.